**Claude's enterprise capabilities in the Claude 3 era**

Claude's suitability for enterprise use cases rested on four capabilities, as listed in the evaluation set of the Claude Cookbook guide "Retrieval augmented generation" (July 2, 2024, written for the Claude 3 era). They were a 200K token context window, tool use for integration with specialized applications, multimodal input, and enterprise-grade security and data handling for sensitive information. The list describes Claude at that time.